During a planning session, a platform engineer at a software startup asks whether any companies that serve developers' tooling and infrastructure needs have joined the catalog of partner products for the team's AI model.

Two were named in Anthropic's changelog entry of November 4, 2026. The new development infrastructure listings in Claude Marketplace included Datadog and Netlify. Claude Marketplace is where teams find partner tools and services to get more from Claude, and developer infrastructure was one of four areas that grew in that update, along with security, creative, and productivity. After the additions, the marketplace held over 25 partner agents and products. The engineer can look for the Datadog and Netlify listings in Claude Marketplace when the team reviews its options.